**Checking stock at forty warehouses**

An inventory assistant for a hardware chain has one tool that returns the stock level at a given warehouse. To answer "where are we low on hinges?", the tool has to be called for forty locations and the results compared. The developer remarks that a short loop in a script would express the job naturally.

Programmatic tool calling, abbreviated PTC, is the Claude Platform feature for this shape of task. It lets tools be invoked from code in an executed script, so the stock tool can be called from inside the loop.

Before adopting PTC, the developer should check whether it pays for this workload. Its page covers that question along with setup, the script execution model and tool invocation from code:

```bash
curl https://platform.claude.com/docs/en/agents-and-tools/tool-use/programmatic-tool-calling.md
```